**Grouping the usage report by `product` alongside `user_profile_id`**

`product` is the extra grouping that cleans up an attribution measurement in the Usage and Cost Analytics API (beta). With `group_by[]=user_profile_id`, the `null` row holds usage that named no user profile, including non-request usage like code execution container time. Group by `product` as well and disregard rows where `product` is `null`. A report containing nothing but the `null` row might be omitting your profiles, so turn to other checks such as counting in your own logs. This measurement works on the Claude API and Claude Models on Google Cloud (Anthropic managed).